A corporate procurement officer has a deadline for his company's climate pledge. He worries about two things: whether the certificates will arrive in time, and how he can trust something he will never see.

Anthropic's case study on Charm Industrial addresses both worries for Charm's buyers. It says that because Charm's Claude-based verification runs in days rather than months, major corporations purchasing carbon removal credits get their verified credits sooner and can meet their sustainability commitments on schedule. On trust, the case study says improved data quality strengthens it. That matters because customers pay for a removal product they will never physically see; Charm stores the carbon as bio-oil underground. The removal can still be tracked and measured, so the quality of the data is what the buyer can rely on.